**Project memory after moving from the Claude Science app**

Project memory that comes over from the standalone Claude Science app behaves differently depending on the chat. In new chats started in the project, Claude uses it. In chats that were moved from the app, Claude can read the memory but can't add to it. Starting a new chat in the project is the fix when memory is off in a moved chat, and it is also how to use a moved file over 30 MB. Organizations with HIPAA compliance enabled don't get project memory moved at all.